**Q: I accepted all tracked changes with a script and now there's an empty bullet where I deleted a list item. Did I break the document?**

An empty bullet in that view is an artifact of the view, not a document defect. Accepting a deleted paragraph mark should join the paragraph to the one below, so a fully deleted paragraph vanishes, and Word does that. Anthropic's docx skill makes a clean copy with a LibreOffice-based script:

```bash
python scripts/accept_changes.py in.docx out.docx
```

It joins correctly except when an empty spacer paragraph follows the deleted one, while `pandoc --track-changes=accept` never joins. When they fail, both strip the text but leave the emptied paragraph, which shows as a stray bullet if it was auto-numbered. Check paragraph deletions in the XML.